# Span status values: `OK`, `ERROR` and unset

`OK`, `ERROR` and unset are the three statuses that an OpenTelemetry span from the Claude API or the Anthropic SDK can have. `OK` means the step that the span represents completed. `ERROR` means the step failed. An unset status means the step stopped without either completing or failing, which happens, for example, when the application sent a `user.interrupt` event.